anthropics/commerce-agents is Anthropic's blueprint repository for building commerce agents on Claude, meaning agents that simplify buying and selling across an online catalog. According to Anthropic, it contains the harnesses, patterns and guardrails an engineering team needs to get a commerce agent running in days. It includes reference implementations of two agents, a shopping agent and a merchant agent, for retail, travel, telecom and ticketing platforms.